The repository `anthropics/prompt-eng-interactive-tutorial` on GitHub holds one of the two interactive tutorials that Anthropic offers as an alternative starting point to its written prompt engineering guide. It covers prompt engineering fundamentals and is filled with examples. Since it was written for Claude 3 models, learners should follow Anthropic's "Prompting best practices" page at any point where the two differ.